# Screen-reader mode in Claude Code

Screen-reader mode is Claude Code's accessible output style: flat text with no decorative borders and no animations. The Boolean setting `axScreenReader` controls it. The key is unset by default, which leaves the mode off, and `false` also gives normal rendering. To turn it on, add this to `~/.claude/settings.json`:

```json
{
  "axScreenReader": true
}
```

## Effect on rendering

While the mode is active, Claude Code draws output with the classic renderer. As a consequence, the `tui` setting has no effect for as long as screen-reader mode is on. One exception remains: background sessions that you attach to still render fullscreen.

## Where the key is honored

Three places can set `axScreenReader`: user settings, managed settings that an organization deploys, and a file passed with the `--settings` flag. Project settings (`.claude/settings.json`) and local settings (`.claude/settings.local.json`) are ignored for this key. A repository therefore cannot force the mode on or off, and your own local file cannot do so either.

## Overriding it for one session

Two per-session controls rank above the stored setting. From strongest to weakest, the order is:

1. The `--ax-screen-reader` command-line flag
2. The `CLAUDE_AX_SCREEN_READER` environment variable
3. The `axScreenReader` key

When the flag and the variable are both present, the flag decides. Either one outranks whatever the settings file holds, and the override lasts for that session alone.